**Working with Claude without switching windows**

Ingrid handles IT for a mid-sized architecture firm, and she keeps hearing the same complaint: people like Claude but dislike leaving their work to visit claude.ai. The firm's one developer, the project teams who talk in Slack, the office staff who use Microsoft 365 and the researchers who spend the day in Chrome all want it closer to hand.

Claude, Anthropic's AI assistant, is available beyond claude.ai in four more ways: Claude Code, Claude Tag in Slack, Claude for Microsoft 365, and Claude in Chrome. Ingrid can match each group to one. The developer fits Claude Code, and the free course "Claude Code in Action" covers using Claude for development workflows. The project teams fit Claude Tag in Slack, the office staff fit Claude for Microsoft 365, and the researchers fit Claude in Chrome.